**`rename_session()` in the Claude Agent SDK**

`rename_session(session_id, title, directory=...)` gives a stored session a name the user chose. It works by appending a title entry to the session's transcript file. The next call to `list_sessions()` reports that name as `custom_title`, and the session's `summary` shows it too. The function is in the Python SDK from `claude-agent-sdk` v0.1.51.

```python
from claude_agent_sdk import list_sessions, rename_session

DEMO_DIR = "/path/to/project"
rename_session(sid, "Haiku corner", directory=DEMO_DIR)
for s in list_sessions(directory=DEMO_DIR):
    print(s.session_id[:8], s.custom_title, s.summary)
```